**Q: We point Claude Desktop at Amazon Bedrock through a VPC endpoint, so we have a custom base URL. Does that mean MCP tool search is off for us?**

Only on older versions. In Claude Desktop on 3P (third-party deployments), MCP tool search, which loads MCP tool schemas on demand, and Claude Code's experimental beta features are on by default when the base URL is at the provider's own host:

* **Amazon Bedrock and Amazon Bedrock Mantle**: Amazon's host, including a VPC endpoint
* **Google Cloud's Agent Platform**: Google's host, including a Private Service Connect name

Your VPC endpoint counts as Amazon's host. Before Claude Desktop 19.56994.0, though, both tool search and the beta features are off by default with these URLs.